**First two tests of a workload authorization grant**

Workload authorization grants (beta) in self-hosted Claude Managed Agents should be tested before agents rely on them. Test one starts a session with only the vault holding the `wag` credential and asks for an MCP tool, confirming the tool call if it waits. The session's events must include `agent.mcp_tool_result` with the tool's answer. Test two repeats this without any vault, and a `session.error` event must show `no credential is stored` for that MCP server's entry.